**`CLAUDE_CONFIG_DIR=/srv/tenant-a CLAUDE_CODE_PROJECT_DIR_NAME=work claude`**

This launch starts Claude Code with its storage under `/srv/tenant-a` and its project directory named `work`:

```bash
CLAUDE_CONFIG_DIR=/srv/tenant-a CLAUDE_CODE_PROJECT_DIR_NAME=work claude
```

The session's transcripts, its saved conversation files, are written to `/srv/tenant-a/projects/work/`, and its auto memory goes to `/srv/tenant-a/projects/work/memory/`. Those paths stay the same no matter which working directory you start from. `CLAUDE_CODE_PROJECT_DIR_NAME` needs Claude Code v2.1.234 or later.